"Can the platform switch to a second model for us?" asks the engineer behind a museum audio-guide app, which writes short exhibit narrations on demand. She would like to list a substitute model in the request and let the server handle the handoff, so the app carries no extra logic.

On Claude Platform that idea is server-side fallback, set through the `fallbacks` parameter. Her app, however, reaches Claude through Claude Models on Google Cloud (Google managed), the offering run by Google on Agent Platform, and server-side fallback is among the features it doesn't support. The `fallbacks` parameter should stay out of her requests. The replacement on this offering is the client-side fallback pattern, which puts the fallback on the client's side of the call, in the audio-guide app's own code, instead of on the server.